**Testing that earlier turns were left alone**

Whether the turns ahead of a `thinking` block still match what they were is something the Claude API verifies when the block is replayed. That verification waits its turn: the API first establishes, through the model check, whether the serving model can read the block at all. A harness that routes among models meets both tests in a single response. The test for an unchanged conversation is known as the prefix check.